`url`, `mount_path`, `checkout` and `authorization_token` configure the `github_repository` resource of a Claude Managed Agents session. They identify the repository, say where it is mounted, pick the branch and carry the GitHub token, respectively. The dict belongs in the `resources` list of `client.beta.sessions.create` in the Python SDK, and the token is read from the `GITHUB_TOKEN` environment variable:

```python
import os

repo = {
    "type": "github_repository",
    "url": "https://github.com/owner/repo",
    "mount_path": "/workspace/repo",
    "checkout": {"type": "branch", "name": "main"},
    "authorization_token": os.environ["GITHUB_TOKEN"],
}
```